Sofia edits video on a second screen while Claude Code refactors her website. She rigged a chime for when it needs her approval, but the sound always comes several seconds late.

The delay comes from the event she chose. Claude Code runs a `Notification` hook with the `permission_prompt` type only after the prompt has waited about six seconds. For a signal the moment Claude asks to use a tool, she should play the chime from a `PermissionRequest` hook, which runs when Claude Code is about to ask for permission.

One prompt escapes that event. Claude Code doesn't run `PermissionRequest` hooks for a sandboxed command's network request, so the `permission_prompt` notification type is the way to get a signal for it. If Sofia runs sandboxed commands, she keeps her `Notification` hook for that case.